Claude Frontier Academy, Anthropic's program for training nominated people in Claude skills, comes with a description of how the engineers who drive the most value with AI work. According to Anthropic, they choose the problems worth solving, build on the company's own systems and data, get the work through security review, and change how the teams around them work. They then teach others, and the skills spread through the company.